**Keeping earlier output when a newer async result arrives**

Overwriting a block can discard output. With async tools on the Claude Messages API, the risk appears after an application leaves a response out of `messages`, so that a call's new result must go in the last `user` message, which allows one result per call. When the block already there is a progress update, meaning a late result for unfinished work, combine its output with the new output in one block. Use the new result's `status`, running or final. There is no need to remove phrases like "so far": Claude learns a late result's `status` from the API.